**Practice exercises with solutions: async tools in Claude Managed Agents**

Background: async tools are a beta feature of Claude Managed Agents that lets the agent keep working while its tool calls run. They are offered on the Claude API, Claude Models on Google Cloud (Anthropic managed), and Claude Platform on AWS.

**Exercise 1.** An agent uses Claude Opus 4.8. Must it move to a newer Opus model before it can use async tools? Name every Opus model that is listed.

*Solution.* No move is needed. Claude Opus 4.8 is listed along with Claude Opus 5, Claude Opus 5.5, and Claude Opus 5.6. Each of these four supports async tools on all three platforms.

**Exercise 2.** A team has not picked its platform yet and wants a model that supports async tools whichever of the three it chooses. Write out the candidates and count them.

*Solution.* There are eleven:

- Fable (3): Claude Fable 5.2, Claude Fable 5.1, Claude Fable 5
- Opus (4): Claude Opus 5.6, Claude Opus 5.5, Claude Opus 5, Claude Opus 4.8
- Sonnet (3): Claude Sonnet 5.6, Claude Sonnet 5.5, Claude Sonnet 5
- Haiku (1): Claude Haiku 5.5

An answer that includes a Claude Mythos model is wrong, because Claude Platform on AWS lists none for this feature.

**Exercise 3.** Explain in two sentences what `managed-agents-2026-04-01` is and what values of its kind are for.

*Solution.* It is the beta header that async tools in Claude Managed Agents require. Beta headers on Claude Platform give developers experimental features and new model capabilities before these are part of the standard API.